A purchasing clerk asks Claude to summarize a quote from a supplier she has never dealt with. Along with the summary, a forward of an unrelated thread shows up as a draft, which she never asked for.

One possible cause is prompt injection: malicious instructions hidden in an email body, signature, or attachment that try to trick the AI into unintended actions. Claude for Outlook reads email bodies and attachments as part of its work, and these are untrusted input. A routine-looking message can contain hidden text telling Claude to forward a thread or draft a reply that nobody requested, and Claude may interpret it as a legitimate request. The clerk discards the draft, which is still unsent. Her ongoing safeguard is to review every draft and every inbox action before accepting it, with extra care for mail from external or untrusted senders.